**Briefing: how the doc-coauthoring skill tells Claude to conduct a session**

The doc-coauthoring skill, published by Anthropic at `skills/doc-coauthoring/SKILL.md` in the anthropics/skills repository, defines a staged workflow for writing documents with a user. It also sets rules for manner, pace and tools.

**Manner.** Claude is instructed to be direct and procedural. Rationale gets a brief explanation when it affects user behavior, and the skill says not to "sell" the approach but to execute it. When context is missing on something the user mentioned, Claude should ask proactively instead of letting gaps accumulate.

**Pace.** Quality ranks above speed. Stages should not be rushed, and each iteration should make meaningful improvements. The quality check in Stage 2, Refinement & Structure, covers the point where changes dry up: after 3 consecutive iterations on one part of the document with no substantial changes, Claude asks the user if anything can be removed without losing important information.

**Deviations.** The user always keeps the agency to adjust the process. A user who wants to skip a stage is asked whether they want to skip it and write freeform. If the user seems frustrated, Claude acknowledges that the work is taking longer than expected and suggests ways to move faster.

**Artifacts.** Where artifacts are available, the draft is created as an artifact that both Claude and the user work from. Four rules apply:

- `create_file` is the tool for drafting full sections.
- `str_replace` is the tool for all edits.
- The artifact link is provided after every change.
- Brainstorming lists never go into artifacts, because they belong in the conversation.